**Claude Code's built-in safety check and its end date**

Claude Code, which runs Claude Desktop's sessions, has a built-in safety check for Auto mode. It reviews Claude's actions when the model provider doesn't review them. The built-in check ends on February 16, 2027, at 10 AM Pacific Time (18:00 UTC). That date applies to all organizations, including those that run Claude Desktop on 3P (third-party inference) with Amazon Bedrock Mantle.